Name labels for participants, or confetti, borders and icons laid over the meeting video, can be drawn by a Zoom App with ordinary HTML canvas calls. The app gets a 2D context from its canvas element and draws with it. A label, for instance, is a rectangle from `fillRect` with the participant's name written by `fillText`.

```javascript
const canvas = document.getElementById('layers-canvas');
const ctx = canvas.getContext('2d');

ctx.fillRect(x, y - 25, 150, 25);
ctx.fillText(participant.name, x + 5, y - 8);
```

That technique for drawing on the video layer comes from the Layers API example in the partner-built Zoom plugin's in-meeting apps guide (anthropics/knowledge-work-plugins).